A data curator reviews a converted plate reader file and sees three things she is unsure about: the manifest is written as a nested object, a detection type reads "absorbance", and one field is called "emission wavelength setting".

All three appear on the list of common mistakes in the instrument-data-to-allotrope skill, part of the bio-research plugin in Anthropic's knowledge-work-plugins repository. The skill converts instrument files to Allotrope Simple Model (ASM) JSON and pairs each mistake with its correct approach:

| Mistake | Correct approach |
|---|---|
| Manifest as object | Use a URL string |
| Lowercase detection types | Use "Absorbance", not "absorbance" |
| "emission wavelength setting" | Use "detector wavelength setting" for emission |

Her fixes follow directly. She replaces the manifest object with a URL string, capitalizes the detection type to "Absorbance", and records the emission value under "detector wavelength setting".